Someone who needs help with Claude Code running in a GitLab pipeline should go to https://gitlab.com/gitlab-org/gitlab/-/issues/573776. That address is issue 573776 in the gitlab-org/gitlab project, and it is the support channel for the beta integration named Claude Code for GitLab CI/CD. GitLab is the company that maintains this integration.